# Decision Guide: Choosing a Reachability Gate

Stage 1 (Default Attack Surface Reduction) of the attack-surface-analysis skill in the Claude Security plugin for Claude Code has Claude design gates, which are patches that cut off code reachable by default but unused by default functionality. These questions follow the stage's rules.

**Will a fresh default install behave identically with every gate applied?** This is the hard requirement. The purpose is to keep the developer's original intent while shrinking what is reachable.

**Is the problem one of ordering?** If input is parsed or verified before the code checks whether its type is enabled, fix the order itself. The configuration check goes ahead of any parsing or verification.

**If not, what is the smallest mechanism available?** Use the platform's smallest native always-on options: an existing option, a new option that defaults to off where the component has none, a build flag, or a server rule. Custom frameworks are to be resisted, because a smaller gate is easier to review and adopt.

**Does the gate change behavior for some non-default configuration?** Then Claude is told to pause and ask the user before including it, and the patch is delivered with a `waiting-` name. A gate that refuses any input accepted today falls in this group in three cases:

- a default install also uses the handler for that input;
- no option lets the input through again;
- the target's own files name an older client that sent it.

**Has the patch been attacked yet?** Each gate patch gets an adversarial review before it goes to validation. A gate is new code and can bring new bugs, memory-safety bugs among them. The report also has to say that if the user or a maintainer rewrites a gate, the rewrite is new code again and needs the same review.